Unattended work in Claude Code can stop for approval when it reaches a skill that declares `allowed-tools` or hooks. Version 2.1.325 introduced this question for both scheduled tasks and `/loop`. To have a particular skill run with nobody present to answer, the user lists it among the allowed permissions: the entry goes in `permissions.allow` and takes the form `Skill(name)`.